When `artifactsEnabled` ("Allow Artifacts") is off or unset in the managed configuration of Claude Desktop on 3P (third-party mode), designs and slide decks already on a device cannot be opened. The key does not delete them. It also has no bearing on live artifacts, which are interactive pages: on a device, those do not depend on `artifactsEnabled`, and the separate key `liveArtifactsEnabled` governs them.